**Q: Every morning Claude Code seems to dig through my repo all over again, and sometimes it guesses wrong about how things are set up. Doesn't it remember the project from yesterday?**

If the project has no CLAUDE.md file, Claude Code begins each session fresh. It has to explore the codebase again, work out which dependencies are needed, and figure out which features already exist. Along the way it sometimes makes assumptions, and those make it harder to steer in the direction you want.

The fix is CLAUDE.md, a Markdown file in the root of your project that Claude Code reads automatically when a session starts. It acts as persistent memory about the project, so the basics are supplied up front instead of being rediscovered.